# Where workflows fit among the Claude Code setups in claude-code-playground

The GitHub repository anthropics/claude-code-playground has a `claude-code/` directory that records how people on the team actually configure Claude Code. Each of its five subdirectories holds one kind of setup.

| Subdirectory | What it holds |
|---|---|
| `hooks/` | Hook examples |
| `claude-md/` | Real `CLAUDE.md` files with commentary |
| `settings/` | `settings.json` examples |
| `workflows/` | End-to-end personal setups that combine the three kinds above |
| `mods/` | Mods, meaning plugins that change what Claude Code does or draw their own UI |

Scope separates `workflows/` from the first three. An entry in `hooks/`, `claude-md/` or `settings/` shows one kind of configuration. An entry in `claude-code/workflows/` shows a whole arrangement: the way a single person, or a single workflow, puts `CLAUDE.md`, settings, hooks, skills, subagents and habits together to get real work done. That list of ingredients reaches beyond the sibling directories, since skills, subagents and habits are named alongside the three kinds that have a subdirectory of their own.

One caveat covers all five subdirectories. The repository's Claude Code README states: "These are personal setups shared as-is, not recommendations." A workflow entry therefore documents what one person or workflow does, and its presence in the repository does not make it a recommended way to configure Claude Code.